**My Stop hook looks for `shell` entries in `background_tasks` to catch Monitor scripts, and it quit matching them. What changed?**

The label changed. Claude Code 2.1.329 (November 19, 2026) changed Stop and SubagentStop hooks to list a Monitor's script as `monitor` in `background_tasks`. Before that release, the script was listed as `shell`.

A hook that identifies Monitor scripts by checking for `shell` will miss them on 2.1.329, so update the check to look for `monitor`. Make the same edit in any SubagentStop hook with that logic, because the change covered both hook events. You can confirm your installed version with `claude --version`.